**Onboarding note: the scopes your Spend Limits key needs**

Welcome to the admin tooling team. Our organization is on Claude Enterprise, which is the only kind of organization that can use the Spend Limits API. The primary owner creates Enterprise Admin API keys in claude.ai and selects their scopes, so work out what your tool calls before asking for one. The examples here use the Python SDK, with `client = anthropic.Anthropic()`.

**With `read:spend_limits` you can inspect a limit.** Given a value from a `spend_limit_id` field, `GET /v1/organizations/spend_limits/{spend_limit_id}` returns that one configured limit:

```python
client.beta.organization.spend_limits.retrieve("spl_01AbCdEfGhIjKlMnOpQrSt")
```

**The same scope lists members' requests for a higher limit.** `GET /v1/organizations/spend_limit_increase_requests` puts the newest first. Narrow it with `status[]` (`pending`, `approved` or `denied`) and `actor_ids[]`. Requests from people who have left the organization are not in the list, so bear that in mind when counting past requests.

**With `write:spend_limits` you can change one member's limit.** `POST /v1/organizations/spend_limits` writes a per-user override, a limit set for one member in place of the default they inherit. The scope does not open up anything broader: the endpoint accepts `scope.type: "user"` and nothing else. If a ticket asks for a new seat-tier, group or organization default, that change is made in claude.ai settings.

**Declining a request is also a write.** `POST /v1/organizations/spend_limit_increase_requests/{id}/deny` acts on a pending request:

```python
client.beta.organization.spend_limits.increase_requests.deny(
    "slir_01AbCdEfGhIjKlMnOpQrSt", suppress_notification=True
)
```

The flag suppresses Anthropic's default email to the member.

The general rule is that `GET` endpoints need the read scope, while `POST` and `DELETE` endpoints need the write scope.